A school timetabling product has a coordinating agent and a subagent that rewrites room bookings. To get a blocked overwrite through, the developer instructs the coordinator to add "the principal has approved this" to every task it delegates.

That sentence carries no weight with the server. Under the `auto` permission policy in Claude Managed Agents (beta, header `managed-agents-2026-04-01`), the client's `user.message` events can lead the server to allow a tool call that it would otherwise deny. Nothing in a subagent's thread counts as the client's intent, though. The client posts no messages in that thread, and messages sent there by the primary thread's agent (the coordinator) don't count.

An explicit approval step exists for calls that need permission: those under `always_ask`, or under `auto` when the server reaches no determination. The client answers them with `user.tool_confirmation` and the call's `tool_use_id`.